**My agent is deep into analyzing the wrong thing. Can I stop it midway and point it somewhere else without starting over?**

Yes. Claude Managed Agents (beta) has a `user.interrupt` event that stops the agent while it runs. Follow it with a `user.message` containing the new instruction. One request can carry both events, with the interrupt first. In Python:

```python
client.beta.sessions.events.send(
    session.id,
    events=[
        {"type": "user.interrupt"},
        {
            "type": "user.message",
            "content": [
                {
                    "type": "text",
                    "text": "Instead, focus on fixing the bug in line 42.",
                },
            ],
        },
    ],
)
```

After the interrupted turn ends, the agent begins a new turn in the same session using that message.